The Claude Code prompt library is a collection of prompts written to be copied and pasted into Claude Code, each tagged by task and role. It serves two situations: exploring ways of working you haven't tried, and finding a first move when you're unsure where to start. The prompts are starting points rather than scripts. Before sending one, replace its details, such as file names and numbers, with your own. An entry that mentions `src/scheduler/queue.ts` or issue #312, for example, needs a path or issue number from your project.